Some documents get rewritten for every customer, with certain values changing from one copy to the next. Such a document can become a reusable template once those values are found, swapped for placeholders called merge fields, and backed by a declaration of the data behind them. In Propper, the Claude marketplace plugin for e-signature agreements, the skill that does this is build-gen-template.